**Telemetry endpoint and the OpenTelemetry export in Claude for Government**

**Telemetry endpoint** is the setting on the Claude for Government Config page that configures the OpenTelemetry export from the Claude applications. That export sends per-session tool and telemetry events to a collector you specify. It is a log stream of its own, separate from the Compliance API, which carries administrative audit events such as sign-ins, role changes, key creations, and seat assignments.